**Why does `commands/foo.md` fail validation?**

*The file is right there in my Claude Code plugin, the path is relative, and the manifest still gets rejected. What am I missing?*

The `./` prefix. Component paths in `plugin.json` are resolved relative to the plugin root, and each one has to begin with `./`. Change the value to `./commands/foo.md` and it satisfies that rule.

Only two keys accept something else. `skills` also takes `"."`, which means the plugin root, exactly as `"./"` does. `mcpServers` also takes an `https://` URL that points to an MCP bundle, such as `"https://example.com/server.mcpb"`. For every other component key, a path that lacks the leading `./` fails validation.